**Q: I've used integrations that spin up a new cloud session per trigger, and others that sit there until something polls them. Is a Claude Code channel just another one of those?**

It follows a different model from both. A channel is an MCP server that pushes events, such as CI results or chat messages, into Claude Code. The event lands in the session you already have open. It doesn't spawn a fresh cloud session, and it doesn't wait to be polled.

Because delivery targets your existing session, events only arrive while that session stays open. For always-on behavior, you run Claude in a background process or a persistent terminal. Channels are a research preview feature that needs Anthropic authentication through claude.ai or a Console API key.